Students in Ms. Okafor's statistics class use a small Claude assistant that she wrote, and she wants them to open the original computation behind an answer. So far she has retyped each question into a browser by hand. Her assistant is based on the Claude Cookbook recipe "Using the Wolfram Alpha LLM API as a tool with Claude" (April 3, 2024; Python SDK; `claude-haiku-5-5`), where the tool's text already carries what she needs.

The population result shown there ended with a link to the Wolfram|Alpha website result for the same query:

```
https://www6b3.wolframalpha.com/input?i=What+are+the+5+largest+countries+in+the+world+by+population%3F
```

She can take that last line from the tool's output and display it under Claude's answer. The same result included a "Wolfram Language code:" snippet beginning `Dataset[EntityValue[`, but for one part only, the flags.